An associate at a private equity firm has an empty leveraged buyout (LBO) spreadsheet from his team and a deal to size by tomorrow. A colleague down the hall has only a trial balance and needs a full set of linked financial statements. Both expect hours of typing.

Claude for Excel covers both cases. The add-in, generally available on Pro, Max, Team, and Enterprise plans, can populate an existing template or generate a new model from a natural language description. The associate opens his template and writes:

"Populate this LBO template with a $500M purchase price and 6x leverage."

His colleague, with no template to start from, opens her trial balance and writes:

"Build a three-statement model from this trial balance."

Claude for Excel is not recommended for final client deliverables without human review, so each of them checks the model before it goes out.